Sample size calculations for a clinical protocol are the reason Anthropic's protocol-writing skill needs Python packages. It lists scipy at version 1.11.0 or later for the statistics and numpy at version 1.24.0 or later for numerical operations, and describes these packages as required for Step 2 of its workflow. A user sets them up by running:

```bash
pip install -r requirements.txt
```

These are the Python prerequisites of the clinical-trial-protocol-skill, found in the anthropics/life-sciences GitHub repository.